Readers pay for a quarterly energy-markets report, and its publisher cares more about thoroughness than the cost of each draft. The developer needs to know which Claude model led on long research tasks.

In Anthropic's November 3, 2026, run of DeepResearch Bench II on the Messages API, Claude Fable 5.1 at `high` effort had the top score on the 44 tasks that all settings answered and the judge fully graded. It beat Claude Opus 5.5 at `medium` by 2.8 points (95% interval 1.4 to 4.3) and Claude Sonnet 5.5 at `high` by 5.2 points (4.0 to 6.5). It cost $6.10 USD per task there, against $1.68 USD and $1.13 USD.

Claude Fable 5.1 at `high` is therefore the setting to try first. One caution applies: over all 50 tasks, with stopped attempts scored 0, its edge over Claude Sonnet 5.5 was 0.2 points.